**How would I even notice that I forgot a server when setting up IP allowlisting for the Claude API?**

The forgotten server's requests to covered endpoints start getting rejected, and your application sees 403 `permission_error` responses. On the Messages API, the message reads:

```
Your IP address isn't in this organization's allowed range.
```

A quiet first few minutes proves little. Changes to the IP allowlist (a beta feature) can take up to 15 minutes to apply, and a job scheduled daily or weekly won't reveal a gap until its next run. Keep monitoring after you save, long enough to cover those infrequent jobs, and add the public address of any system that turns out to be missing.